After two weeks at a client's cement works, a consultant has interview notes, a stack of documents, a tag list and an equipment register, and no organised account of what they add up to. The domain-analyst component of the Timebase Atlas plugin, listed on the Claude marketplace, is made for this stage. It turns source material about a domain into a structured Timebase Atlas domain summary. The material can be a description, interview notes, documents, tag lists, equipment registers or exports, so everything the consultant collected fits. The summary covers entity types, among other things. Once confirmed, a domain summary is something the plugin's architect component can design an ontology from.